**Got a sample prompt for month-end variance commentary in Cowork?**

Point Claude Cowork at the folder that holds your actuals, prior period, budget and chart of accounts, then paste this:

```
Draft this month's variance commentary for the monthly review. Compare actuals to last month and to budget, and for every line that moved more than 10% or $50K explain what moved and why, in plain English for a leadership audience. Write it to the close folder.
```

The prompt sets a materiality threshold (10% or $50K), names the audience (leadership) and says where the output goes (the close folder). It works with or without the Finance plugin.